Suppose a moving company's quote assistant starts giving worse answers the week after a large cleanup commit. That commit froze the system prompt, stopped trimming old tool results and changed how room photos are retained. Nobody can say which part is responsible, and undoing the commit would undo all three.

The assistant uses Claude Sonnet 5.5 on the Claude API, and the cleanup targeted preserved thinking, which invalidates `thinking` blocks after any edit to the `system` prompt, `tools` or earlier messages. The migration rule is one cause per diff, for two reasons. A revert is clean, removing only the faulty change. The measured effect is also attributable to that one change.

Split into three diffs, each is checked with `prefix_diff.py` against its own attribution line, the printed description of the single edit it should clear, and each is kept or reverted separately.